Beta header removal for Claude Opus 5.6 varies with the model being left behind. From Claude Opus 4.7 or 4.6, drop any header sent for the 1M token context window, because Claude Opus 5.6 serves the full window without one. From Claude Opus 4.5, drop `interleaved-thinking-2025-05-14` and `effort-2025-11-24`. From Claude Opus 4.1, drop `interleaved-thinking-2025-05-14`, `token-efficient-tools-2025-02-19`, and `output-128k-2025-02-19`. These removals are recommended changes for Messages API code.